An analytics developer at an architecture firm reports agent activity per employee. Several colleagues sometimes write into the same Managed Agents session, and in those sessions some of the agent's work lands in her report's "unknown user" row.

Her report groups the Claude API's OpenTelemetry spans by the `user.id` attribute. A turn is the agent's work on a session thread for one trigger, and its `anthropic.session.turn` span has `user.id` only if all of the turn's messages have the same one. When a turn includes messages from two different user IDs, the turn's span carries none.

The gap extends downward. After a message with a different ID, the spans under the turn, such as `anthropic.model_request` spans and tool spans, don't have `user.id` either. Her report should allow for a missing value on shared turns and not treat it as broken tracing.